**Q: I run a SaaS product built on Claude and keep seeing "user profiles" mentioned. What is a user profile, exactly?**

A user profile gives one of your end customers an opaque identifier that Anthropic can see on your traffic. The feature is aimed at platforms like yours, which build a product on Claude and serve outside customers through it. You create a profile for each end customer, and from then on you attach that profile's ID to every request you make to Claude on that customer's behalf. "Opaque" means the ID is just a label: Anthropic issues it, and it carries no details about who the customer is.